# `reveal_token` and `rotate_token` on `client.beta.tunnels` (Anthropic Python SDK)

`client.beta.tunnels.reveal_token(tunnel_id)` reveals a tunnel's token by calling POST /v1/tunnels/{tunnel_id}/reveal_token. `client.beta.tunnels.rotate_token(tunnel_id, **params)` rotates the token by calling POST /v1/tunnels/{tunnel_id}/rotate_token. Both are beta methods of the Anthropic Python SDK, and both return a `BetaTunnelToken`. Their signatures differ in one way: `reveal_token` lists only the tunnel ID, while `rotate_token` also takes request parameters as keyword arguments.

```python
# client is the SDK client
token = client.beta.tunnels.reveal_token(tunnel_id)
rotated = client.beta.tunnels.rotate_token(tunnel_id, **params)
```